A Claude Enterprise member who reaches a limit can ask for more without leaving Claude, and admins review that request. The limit reached may be either of two, since each request is counted toward the group's shared budget and toward the member's own limit, and the first to run out stops the member. Member limits stay in place to guard against unusually high individual use under pooled group budgets, which Anthropic announced as generally available on October 28, 2026.